Can the keys be named while the schema is being written? That question decides how to replace a Python `dict` or TypeScript `z.record()` field in Claude structured outputs, for which Claude can only return `{}`. Opening hours for seven weekdays have known keys, so they fit a nested Pydantic model in Python or `z.object()` in TypeScript. Freeform labels found in a document have unknown keys, so they fit an array of items that each carry a `key` and a `value`. Certain rules differ for Claude 5.5 and earlier models.